A design agency brings in contractors every month to work on Claude-powered copywriting tools. The operations developer keeps a spreadsheet of who was invited, who has left and which keys exist, and updates everything by hand.

The Admin API on Claude Platform is the API for organization management. It includes managing members, invites and keys, the three things his spreadsheet tracks.

He can use the Admin API through the SDKs or through the CLI. An SDK suits the agency's onboarding service, while the CLI suits a shell script or a one-off change from the terminal. Authentication and usage are covered in the guide at `https://platform.claude.com/docs/en/manage-claude/admin-api.md`. Endpoint parameters, responses and pagination are in the reference at `https://platform.claude.com/docs/en/api/admin.md`.